A local radio station's ad-copy agent normally writes thirty-second scripts. One advertiser wants a rate sheet as a spreadsheet, so the developer edits the stored agent, runs the job and edits it back by hand.

Claude Managed Agents (beta) handles one-off changes at session creation. A session is one run of an agent, and its `agent` field accepts a form with `type: "agent_with_overrides"`. That form takes the agent's `id`, an optional `version`, and session-local values for any of `model`, `system`, `tools`, `mcp_servers` and `skills`.

```json
{
  "agent": {
    "type": "agent_with_overrides",
    "id": "agent_abc123",
    "system": "Build advertising rate sheets.",
    "skills": [{ "type": "anthropic", "skill_id": "xlsx" }]
  },
  "environment_id": "env_abc123"
}
```

Passed to `client.beta.sessions.create` (Python or TypeScript), these values apply to this session alone, which removes the need to edit and restore the agent.